A `public` getter method supplies the schema property name when the Claude Java SDK derives a structured outputs JSON schema from a class whose field is `private`. For example, the `private` field `myValue` paired with the `public` method `getMyValue()` produces a property called `"myValue"`. A getter whose name doesn't follow the usual convention needs the Jackson annotation `@JsonProperty` on the method.

```java
static class Example {
    private String myValue;

    public String getMyValue() {
        return myValue;
    }
}
```